**`CLAUDE_CODE_RETRY_WATCHDOG_MAX_SUBAGENT_MODEL_LIMIT_WAIT_MS`**

`CLAUDE_CODE_RETRY_WATCHDOG_MAX_SUBAGENT_MODEL_LIMIT_WAIT_MS` caps, in milliseconds, how long a Claude Code subagent's request waits for a per-model weekly limit, such as the Opus limit, to reset. It needs `CLAUDE_CODE_RETRY_WATCHDOG` set and v2.1.336 or later, and has no cap by default. On a Fable model it also covers the session and weekly limits. As with `CLAUDE_CODE_RETRY_WATCHDOG_MAX_USAGE_LIMIT_WAIT_MS`, a reset beyond the cap fails the request at once, unless usage credits have room or couldn't be checked; then it is retried until the cap passes. With both variables set, the lower cap applies.

```bash
export CLAUDE_CODE_RETRY_WATCHDOG=1
export CLAUDE_CODE_RETRY_WATCHDOG_MAX_SUBAGENT_MODEL_LIMIT_WAIT_MS=900000
```